A user types a new instruction while the Claude Managed Agents session is blocked on a tool approval, the app forwards it as a `user.message`, and the API answers 400. The same error appears if the session has paused at its budget cap. Both situations admit only settle events, like tool results and confirmations. Sessions using async tools usually do take the message while waiting on the client. The session's `stop_reason` identifies the state: `requires_action` for a pending call, `budget_reached` for the budget pause.